Oak National Academy's library of national curriculum-aligned lessons and resources covers every national curriculum subject across Key Stages 1 to 4, according to its connector listing in the Claude marketplace. The listing also says that the library is planned for progression across these phases and has cross-curricular links between subjects. Users can access it with Claude through the Oak connector.